Three people at a meal-kit company have approved a new Claude support prompt by reading it in a shared document. Nobody has yet typed "my box arrived late" into a live chat that uses it.

How well a prompt works is hard to know without deploying it in a test production setting and running evaluations. Anthropic's customer support agent guide therefore builds a small application from three parts: the prompt, the Anthropic SDK, and Streamlit, a Python framework, as the user interface. It needs Python 3.10 or later and a Claude API key set as `ANTHROPIC_API_KEY`.

```bash
pip install anthropic streamlit python-dotenv
streamlit run app.py
```

A `ChatBot` class in `chatbot.py` handles the calls to `claude-opus-5-6`, and `app.py` draws the chat window. With it running, the team can evaluate the bot systematically, combining quantitative and qualitative methods against its defined success criteria.